An office manager at a dental practice has been asked to approve a Claude plugin that redirects the practice's domain. She has two questions: could it send visitors to a bad destination, and could a colleague make a purchase by accident while chatting?

WeInc describes its plugin, Domain for Anything, as "safe by design" and gives specific grounds for the phrase. The plugin refuses four kinds of destination: shortened links, downloads, non-https addresses and fake sign-in pages. It accepts https pages such as a booking page, a Notion page or a Google Doc. On the second question, WeInc states that nothing is bought in the chat. A colleague can ask Claude "is this domain free?", but the conversation does not include a purchase. These are WeInc's own statements about its plugin.